**Q: When an MCP server pops up a form in Claude Code and I fill it in, can a script look at my answer before it goes back to the server?**

Yes. An MCP server's request for user input is called an elicitation, and Claude Code fires the `ElicitationResult` hook event after the user responds to one. A hook on that event can observe the response, modify it, or block it before Claude Code sends it back to the MCP server.

There is one exception. A separate event, `Elicitation`, lets a hook answer the request on the user's behalf. When an `Elicitation` hook answers, Claude Code sends that answer to the server without running any `ElicitationResult` hooks, so they never see hook-supplied answers.